Claude Desktop on third-party (3P), the deployment mode that routes model inference through a provider the organization configures, can send crash reports and product analytics to Anthropic. Both are scrubbed of conversation and user data before they are sent. An organization can also fully disable crash reports and product analytics through configuration keys.